When a long-chat application moves to the Amazon Bedrock listing that isn't bedrock-runtime, five models that otherwise appear widely drop off the list for automatic summarizing. The Claude API, Claude Platform on AWS, Claude Models on Google Cloud (Anthropic managed) and Amazon Bedrock (bedrock-runtime) all carry them for Messages API threshold compaction (beta). The five are Claude Fable 5.2, Sonnet 4.6, Sonnet 5.6, Opus 4.6 and Opus 5.6.